**Q: My result handler in the Python Agent SDK assumes `tool_use_result` is always a dict, and it blows up after Claude lists MCP resources. Why?**

That assumption fails for `ListMcpResourcesTool`, the tool that lists MCP resources. Its result is a list, so `tool_use_result` holds a `list` for this tool and your handler needs to branch on the type. Each entry describes one resource: its `uri`, its `name`, the `server` that provides it, and optionally a `mimeType` and a `description`.

```python
[
    {
        "uri": str,
        "name": str,
        "mimeType": str | None,
        "description": str | None,
        "server": str,
    }
]
```